**Knowledge skill versus runbook skills in Anthropic's Claude Tag deployment**

Skills are markdown files of natural language instructions, plus files Claude can reference when needed, that teach Claude to do a task to a team's style and requirements. Anthropic's data team described two kinds in its August 2026 account of the Slack analytics agent it built on Claude Tag.

The *knowledge skill* teaches where the data is: which tables to use and how the semantic layer is organized. The team's first instinct was to deploy with this alone. It quickly determined that the result would be correct numbers that stop short of useful insights, because data consumers tend to ask open-ended, ambiguous questions.

The *analytics or runbook skills* teach how an analyst would work with the data. The team mounted several next to the knowledge skill, including these:

| Skill | What it covers |
|---|---|
| Forecasting | When and how to fit a simple trend, seasonality assumptions, and when to refuse because a series is too short or too noisy |
| Cohort and retention analysis | Standard cohort definitions, the retention curve template reported to leadership, and gotchas such as left-censoring and survivorship |
| Funnel analysis | Canonical stage definitions for key product funnels, which keep responses consistent |
| Charting | Which chart type suits which question, color palettes, and when a table is clearer than a plot |
| Analytical writing | The structure of a finding (TL;DR first, number, mechanism, caveat) and hedging that fits the degree of confidence |

In the team's view, every data team likely has such conventions already, but they usually live in someone's head and are only occasionally documented. Writing them down as skills lets Claude apply them as consistently as a data scientist would.